Targeting a specific slide or cell, chaining several edits without losing context, and getting results that match an organization's standards and voice are three things Anthropic says a Claude user can achieve by going past basic requests. Anthropic calls this approach prompting "with intent." The techniques for it are taught in an on-demand webinar named "Best Practices: Claude for Excel and Claude for PowerPoint."